An operations engineer on call has AWS credentials in his shell and no application code at hand. He wants to put away one finished thread, an execution thread within a session of Claude Managed Agents on Amazon Bedrock, straight from the terminal.

The beta Archive Session Thread endpoint can be called with curl, signed with AWS SigV4:

```bash
curl https://bedrock.$AWS_REGION.amazonaws.com/anthropic/v1/sessions/$SESSION_ID/threads/$THREAD_ID/archive \
    -X POST \
    -H 'anthropic-version: 2026-10-21' \
    -H 'anthropic-beta: managed-agents-2026-04-01' \
    --aws-sigv4 "aws:amz:$AWS_REGION:bedrock" \
    --user "$AWS_ACCESS_KEY_ID:$AWS_SECRET_ACCESS_KEY" \
    -H "x-amz-security-token: $AWS_SESSION_TOKEN"
```

He sets `AWS_REGION`, `SESSION_ID` and `THREAD_ID` first. The region appears twice, in the hostname and in the signing string that ends in `bedrock`. His access key ID and secret access key go to `--user`, joined by a colon, and the session token travels in the `x-amz-security-token` header.